**Why a Bedrock IAM role doesn't work for Claude Platform on AWS**

An IAM role that lets a Claude apps gateway call Amazon Bedrock gives no access to Claude Platform on AWS, even though an empty `auth` block on the `anthropicAws` upstream uses the same default credential chain as the Bedrock upstream. The two services run in different AWS accounts. Claude Platform on AWS also signs SigV4 requests under a service name of its own, `aws-external-anthropic`.